**Q: When is thinking actually worth it, and does it only happen once, before Claude starts answering?**

Thinking pays off most on complex multistep reasoning and on reflection after tool use. It isn't limited to the start: Claude can also think between tool calls, which is called interleaved thinking. On models with adaptive thinking (Claude 4.6 and later and Claude Mythos Preview), your prompt can steer both the thinking before a response and the thinking between calls. This prompt asks Claude to assess what its tools returned before acting:

```text
After receiving tool results, carefully reflect on their quality and determine optimal
next steps before proceeding. Use your thinking to plan and iterate based on this new
information, and then take the best next action.
```